While auditing an agent built on the Claude API, a contractor finds that lumping all tool output together hides the story: whole documents and one-line acknowledgments sit in the same total. The Claude Cookbook's context engineering notebook separates them with a size heuristic. Any `tool_result` body longer than 5,000 characters is treated as a file-read result, and the rest count as other tool results. A body that is not a string is serialized with `json.dumps` before it is measured. In Python, for a `tool_result` content block named `block`:

```python
import json

body = block.get("content", "")
body = body if isinstance(body, str) else json.dumps(body)
key = "File-read results" if len(body) > 5000 else "Other tool results"
```

The rule looks only at length and never checks which tool produced the output. In the notebook's baseline run (March 20, 2026), it labeled 8 blocks as file reads and 2 as other results.